Suppose your OpenTelemetry traces show the events that your code sent to a Managed Agents session, but you also need to see the agent's model requests and the tools that the Claude API ran for it. The spans you already have come from the Anthropic SDK, whose SDK tracing follows your outgoing requests. What the agent does within the session, along with the session itself, is recorded by a separate feature to set up: API tracing.